A Maintainer or group lead in the Model Context Protocol (MCP) project who is unsure whether a call is theirs should make it and write it down rather than pass it upward. Sending it higher is appropriate only if they are blocked, if the outcome affects the whole project, or if process explicitly demands it. The aim is speed, and saving the Core Maintainers' time for cross-cutting matters. SEP-2148 (MCP Contributor Ladder, created 2026-01-15) names this principle delegation as default.